The `ant` CLI can be used on a Windows computer by installing it inside Windows Subsystem for Linux (WSL) with the curl command:

```bash
curl -fsSL https://platform.claude.com/install/ant.sh | sh
```

One condition follows. If you sign in to the Claude API with the CLI inside WSL, your code has to run inside WSL too, so that it finds your sign-in.